Update User (`POST /v1/organizations/users/{user_id}`), the Claude API's beta endpoint for changing a member's organization role, accepts four roles when the organization is a Console or API organization: `user`, `developer`, `billing` and `claude_code_user`. The `admin` role is excluded, since it cannot be assigned through the API. A body that makes a member a developer looks like this:

```json
{
  "role": "developer"
}
```